For a security team that wants attestation changes expressed in the Open Cybersecurity Schema Framework, known as OCSF, a documented path exists. The team first collects the changes as Security posture activities from the Activity Feed of the Compliance API, using a Compliance Access Key that covers the organization and holds the `read:compliance_activities` or `read:org_audit` scope. Anthropic describes how those events correspond to the framework under the title "Map Security posture events to OCSF".